**We moved to the Anthropic managed flavor of Claude on Google Cloud, and I'd written off API tracing as unavailable there. Was I wrong?**

That view is out of date. API tracing became available on Claude Models on Google Cloud (Anthropic managed) on December 15, 2026. Setup has two requirements. First, the person doing it needs the `roles/claude.admin` role. Second, that person adds an OpenTelemetry destination, which is the place the spans are sent, either in the Claude Console or with the Admin API. Once the destination exists, the API exports spans for your requests to it. The December 15 announcement named the Anthropic managed offering specifically.